A ticket from IT lands with a developer at a camping-gear rental service: the mail provider rejects anonymous senders, and here are an account name and a password. Her inventory-reconciliation agents run on Docker Compose, and she has to put the two values somewhere.

A self-hosted Claude Managed Agents server authenticates to the SMTP server with `mail.username` (`CMA_MAIL__USERNAME`) and `mail.password` (`CMA_MAIL__PASSWORD`). Both start out unset, and they're configured as a pair or skipped as a pair. With one missing, no email can be sent, and under some risk detection settings the server doesn't start.

The name goes in the settings file:

```yaml
mail:
  host: smtp.example.com
  from: cma-server@example.com
  recipients:
    - alerts@example.com
  username: mailer
```

The password is environment only, so it goes in `.env` in single quotes:

```text
CMA_MAIL__PASSWORD='your-password'
```

A restart applies both.